**In most of the Claude API's External Storage errors, `field` points at the request field I got wrong. Same for `storage_changed_concurrently`?**

Here it means something different. In the beta External Storage API, which manages buckets in an organization's own cloud account, `BetaStorageChangedConcurrentlyErrorDetails` has `error_code: "storage_changed_concurrently"` and a `field` string that names the storage setting that changed. The error arrives as HTTP 409 when another request changed that setting while yours was running, so your request left the setting as it is. Read the Workspace, then send the request again if you still want the change.